"Is blast radius bounded by the environment?" appears among the six evaluation questions in Anthropic's "The enterprise guide to securing coding agents." The guide says such a bound limits the severity, and therefore the risk, of an incident. A good answer is kernel-level sandboxing that admins can require and set to fail closed, or an isolated VM for each session, along with egress allowlisting at the network layer. A weak answer is "The agent is instructed not to leave the working directory."